**Who to ask before running agents on your own server**

Marek maintains the dispatch software for a regional bus operator. He wants to run agents on a server that his own team operates, and he has spent a morning trying to work out how to get started.

What he wants is self-hosted Claude Managed Agents, and access to it comes by request. To make the request, he contacts his company's Anthropic account team.

One check could save him the message. If Marek belongs to a Claude Console organization that already has access, he signs in to the Claude Console at https://platform.claude.com and switches to that organization. If none of his organizations has access, the Anthropic account team is the route to requesting it.